A developmental biologist studying how bone forms has two enormous sets of measurements taken cell by cell, and combining them by hand has stalled her project. She wants something that can analyze both together and suggest ideas worth testing.

Biomni, the biomedical AI agent powered by Claude and built by Stanford researchers, automates this kind of joint analysis. It works on large-scale scRNA-seq data (single-cell RNA sequencing) and scATAC-seq data (single-cell chromatin accessibility) together to generate novel hypotheses. Anthropic's case study on Biomni describes a result close to her field: one team discovered novel transcription factors regulating skeletal lineages, a finding that emerged from Biomni's comprehensive analysis of massive single-cell datasets. Transcription factors are proteins that control which genes are switched on.